A user asks about a company's risks, and the application needs to hand Claude the part of a financial report that covers them. It pulls up the piece titled "Risk Factors" and assembles a prompt that pairs the question with that piece:

```
<user_question>
What risk factors does this company have?
</user_question>

<financial_document>
(Risk Factors portion of the report only)
</financial_document>
```

The `financial_document` tags contain just the relevant chunks, and the `user_question` tags contain what was asked. Selecting content per question in this way is Retrieval Augmented Generation (RAG).